**Canto's CEO built his own app with Claude, so he must be an engineer by background, right?**

He isn't. Wain Kellum, CEO of the digital asset management company Canto, described himself as a non-engineer in Anthropic's customer story. He started with a simple app, then decided he wanted a version on the Apple App Store with Apple Health integration, which became its own project. The work had him using Claude Design, Claude Code, and a browser sidebar for the web server, the database server, and the Apple developer tasks. Kellum believes that "to lead in today's world, you have to become a builder yourself," and that transformation only happens if the CEO leads from the front.